**How to review your organization's plugin sources, and remove or restore an Anthropic catalog**

These steps are for someone who manages plugins in a Claude Team or Enterprise organization, such as an Owner.

**Review the list.** Go to **Marketplaces** in **Organization settings**, either the tab inside **Plugins & skills** or the separate page. Every marketplace that supplies your plugins appears with a sync status and an item count. Open one to see its controls. After a failed sync, that page gives the date and the reason, and adds a **View affected items** link when any plugins were skipped.

**Check the default availability.** **Default access** on a marketplace's page applies to its plugins that lack an individual setting, future additions included. With Anthropic's directory you can pick only **Not available** or **Available to install**.

**Remove a catalog.** A catalog source, such as Anthropic's directory or a partner catalog, can be removed so that members no longer see its plugins:

1. In **Marketplaces**, find the row with **Catalog** under its name. Its **Sync** column reads **Managed by Anthropic**, or **Managed by** followed by the partner's name.
2. Open the menu at the end of the row and select **Remove from organization**.
3. In the **Remove source** dialog, select **Remove**.

**Bring it back.** The path depends on your layout:

| Layout | Steps |
| :- | :- |
| **Marketplaces** tab of **Plugins & skills** | **Add**, **Add marketplace**, **Browse Anthropic sources**, then **Add** next to the catalog |
| **Marketplaces** page | **Add marketplace**, **Browse Anthropic sources**, then **Add** next to the catalog |